**`anthropic_beta_claude_tag_slack_channel` resource**

`anthropic_beta_claude_tag_slack_channel`, in Anthropic's Terraform provider, sets a Slack channel up in Claude Tag and manages its settings. The `slack` argument takes Slack's own workspace and channel IDs. It relies on the Claude Tag API, a beta for Claude Enterprise organizations only. Running `terraform apply` on this HCL block turns Claude on in the channel and stores instructions:

```hcl
resource "anthropic_beta_claude_tag_slack_channel" "incidents" {
  slack = {
    workspace_id = "T01ABCD2EFG"
    channel_id   = "C0123456789"
  }

  settings = {
    enabled = true

    instructions = <<-EOT
      Answer in the thread of the alert or report you're asked about.
      Lead with what's broken and who's affected, then the next step.
    EOT
  }
}
```